**Q: Besides alerting, what is a behavior baseline for an AI agent good for?**

Anthropic's Zero Trust for AI agents guide names two purposes for knowing what "normal" looks like for an agent. The first is access control. The baseline supplies a behavioral attribute for ABAC-based access control, so requests that fall outside established patterns can be flagged or restricted.

The second is recovery. If a configuration change degrades performance, or a malicious actor compromises the agentic service, a captured baseline serves as a recovery point. You can restore the agent to a known good state rather than rebuilding it from scratch.